**Where (0, 0) is**

The point (0, 0) lies at the top-left corner of the rendered page when an application runs the Claude API's browser use tool (`browser_toolset_20260801`). No surrounding window frame or desktop is part of the measurement, because positions refer to the pixels of a full-viewport `screenshot`. Magnifying part of the page with `zoom` changes none of this: the `region` it receives and any clicks that follow stay in the original frame. These units are called viewport pixels.